**Q: What GCP resources make up a Claude apps gateway deployment? I need a list for planning.**

The Google Cloud example deployment, which is a working example to adapt and not a supported production setup, has six parts:

- A Cloud Run service or a GKE Deployment that runs the gateway container.
- An Artifact Registry repository that holds the gateway image.
- A Cloud SQL for PostgreSQL instance with a private IP only, which is the gateway's store for session state.
- Secret Manager secrets for `gateway.yaml`, the JWT signing key, the OIDC client secret, and the Postgres URL.
- A service account with `roles/aiplatform.user` for calling Google Cloud's Agent Platform.
- An HTTPS front end that you provide, either an internal Application Load Balancer in front of Cloud Run or an internal GKE Ingress of class `gce-internal`.